**Team memo: trying tool search on Fable, Mythos and Haiku models**

We want to compare model families on our tool catalog, and the tool search tool on the Claude API supports all three families in the trial. It is a stable feature meant for hundreds or thousands of tools: Claude searches names, descriptions, argument names and argument descriptions, then loads only the definitions that it needs.

The baseline is this Python SDK request, where `get_weather` and `search_files` are deferred, meaning they load only once discovered:

```python
client = anthropic.Anthropic()

response = client.messages.create(
    model="claude-opus-5-6",
    max_tokens=2048,
    messages=[{"role": "user", "content": "What is the weather in San Francisco?"}],
    tools=[
        {"type": "tool_search_tool_regex_20251119", "name": "tool_search_tool_regex"},
        {
            "name": "get_weather",
            "description": "Get the weather at a specific location",
            "input_schema": {
                "type": "object",
                "properties": {"location": {"type": "string"}},
                "required": ["location"],
            },
            "defer_loading": True,
        },
        {
            "name": "search_files",
            "description": "Search through files in the workspace",
            "input_schema": {
                "type": "object",
                "properties": {"query": {"type": "string"}},
                "required": ["query"],
            },
            "defer_loading": True,
        },
    ],
)
```

For each run, replace `model` with a supported ID:

- Haiku: `claude-haiku-5-5`, `claude-haiku-4-5-20251001`
- Fable: `claude-fable-5`, `claude-fable-5-1`, `claude-fable-5-2`
- Mythos: `claude-mythos-5`, `claude-mythos-5-1`, `claude-mythos-5-2`, `claude-mythos-preview`

As for where the search happens, Anthropic runs this tool server-side. The definitions that we send are searched in memory on each call, and nothing is stored once the response comes back. Tool search is eligible for zero data retention (ZDR), with restrictions that apply to Covered Models.

A developer can also write a custom tool search that runs client-side. This trial uses only the server-side tool, so the search mechanism stays the same while the model changes.